Reaching one and the same account by every route is the result to verify. Create it on the connector's claude.ai test page with **Connect** and **Continue with Claude**, checking that the pages match those on your test server. Log out of your product, click **Test again**, and return through **Continue with Claude**. Log out once more, click **Test again**, choose **Use a different login**, and use the Claude sign-in button on your login page. Together these runs make up the full test of sign-up from your connector, a signing in with Claude beta feature.